**Q: Our database stores only the text of Claude's replies, and we rebuild the conversation from it on each request. Good enough?**

Not for current Claude models. Every assistant turn should return to the history in precisely the form the Claude API sent it, and that includes its thinking blocks, which hold Claude's reasoning for that turn. A text-only copy drops them. Save the complete assistant turn, send it back unmodified, and treat the history as append-only: new turns go on the end and old ones stay untouched. This matters especially on models with preserved thinking, where editing an earlier message invalidates all thinking blocks after it and the request can come back with a 400 error.